**To dodge tool-list changes I put every callable function in the system prompt and exposed one generic dispatcher tool. Clever, or did I just move the problem?**

You moved it. On Claude API models with preserved thinking, such as Claude Fable 5.1, each `thinking` block is bound to the top-level `system` prompt as well as to the `tools`. When the callable functions are named in the prompt, adding or removing one is a system prompt edit, and the replayed thinking blocks no longer match.

The dispatcher design can stay. Keep the system prompt fixed for the whole conversation, and announce each change in a message appended to the history, for example "You can now call X". Announce removals in an appended message too.